**I'm the Owner of our Claude Team organization and people keep asking me for the same connector. How do I turn it on for everyone, and does that connect me as well?**

Open the connector's page in the Connectors directory and select **Connect for your team** or **Make available to org members**. That adds the connector, which links Claude to an outside app or service, for everyone in your organization. If the page has an **Admin** menu, the option is in there. The same steps apply to Owners on Enterprise plans.

Your own connection is a separate step. After adding the connector for the organization, connect your own account with **Connect to Claude** or **Add**, whichever the page shows. Members likewise connect with their own accounts.